**Permissions exist in IAM, yet the CMEK check fails**

Suppose an administrator set up access for Anthropic's role through IAM, and verifying the customer-managed encryption key (CMEK) on AWS KMS still doesn't succeed. The problem is the location of the grant. IAM-based access in place of a key policy grant is a known cause of failed verification on AWS KMS. What Anthropic's role needs is access stated directly in the key's own key policy.